**Settings beyond the user-level baseline**

Besides the baseline seeded from the runner host's `~/.claude/`, a Claude Code self-hosted session reads two more settings files. Managed settings come from the runner image's standard system path, in `managed-settings.json`. Repository-specific settings stack on top of the baseline, provided the session isn't a project thread, and no more than one repository's file counts when a session has several. That repository file is the committed `.claude/settings.json`. Self-hosted environments are available as a public beta to Team and Enterprise plans.